**OAuth login works fine in the browser, so auth must be OK, yet our Claude Enterprise MCP tunnel connector never connects. Where else should I look?**

Browser sign-in isn't the whole flow. The usual culprit is a token endpoint that Claude can't reach, so send the token exchange through the tunnel:

1. Add a tunnel route for the authorization server.
2. Together with an Owner, set the Tunnel OAuth configuration so that **Token endpoint** uses that route's tunnel hostname. Do the same for **Registration endpoint** if you have one.
3. Watch the proxy's log during a sign-in, and verify that the token request shows up and that the authorization server responds.

Tell members that they'll need to connect again once this is done.